**Q: I'd like Claude for Government to place people according to the groups they belong to in our directory. When can I set that up, and where?**

You do this with provisioning rules, which place people by group membership. They are added on the **Identity and access** page of the Claude for Government admin portal.

There is one prerequisite: your identity provider has to have pushed at least one group over SCIM. So connect SCIM first, which you can do in the Provisioning step of the tenant setup wizard, and let the provider push a group. After that first group arrives, you can add the rules.